A computer science student has no API key and no budget yet, and he wants to know whether a sample multi-agent project even runs on his laptop.

The support-desk example in the GitHub repository anthropics/single-agent-loop-kit has an offline check for that. Setting `KIT_MODEL=fake` selects an offline stand-in model, so the eval runner can be exercised with Python 3.10 or newer and nothing else: no key, no install, no spend.

```bash
cd single-agent-loop-kit/examples/support-desk
KIT_MODEL=fake python3 evals/run_eval.py --variant smoke
```

The output should end with `19 tasks ran on the offline stand-in model, 0 harness errors. The plumbing works.` He gets no score from this run. The stand-in follows keyword rules, so the run checks the plumbing and is not scored.